Turning off Anthropic Human Review is a requirement of Enterprise Frontier Safeguards (beta), and an organization may not be allowed to do it. If Anthropic has not approved the organization to turn it off, a Claude Admin API request attaching your Amazon S3 bucket fails with `approval_required`. If the organization's own policy rejects the request, for instance by demanding Anthropic Human Review, the code is `workspace_policy_violation`. Check the `message` too: nothing was altered unless it names changes that were saved.